To learn how many tokens a Claude request contains while working on the `bedrock-runtime` endpoint of Amazon Bedrock, reach for an AWS SDK, even if the rest of the application sends messages with one of Anthropic's client SDKs. The operation to call is Bedrock's `CountTokens` API. It covers select Claude models rather than all of them.